**Q: Claude's login says "Check which account you're signed in to", and a developer's Claude Code won't connect either. Related? We use Google Workspace.**

They can be. On Enterprise plans and Console organizations using SCIM provisioning, both are symptoms of an email mismatch between Google Workspace SCIM provisioning and SAML single sign-on (SSO). The "Check which account you're signed in to" message appears when the SSO callback shows a different email than the one the person entered at login. In the Claude Code CLI, the problem shows up as an email mismatch error during the authentication flow, which prevents the person from connecting to your organization. A person may run into one or more of these symptoms.